# Worked example: three developers, one billing cycle of Agent SDK usage

Since June 15, 2026, Claude Agent SDK usage on a Claude plan has been paid from a monthly Agent SDK credit, worth $20 on Pro, $100 on Max 5x, and $200 on Max 20x. Suppose three developers each set out to run Agent SDK work worth $35 within one billing cycle.

**Amara has Pro, has claimed her credit, and has usage credits enabled.** The monthly credit is always drawn first, so the first $20 of her usage empties it. The remaining $15 flows to her usage credits at standard API rates. Had she not enabled usage credits, her Agent SDK requests would have stopped at the $20 mark and stayed stopped until the credit refreshed.

**Jonas has Max 20x and has claimed his credit.** His $35 comes entirely out of the $200, which leaves $165 for the rest of the cycle. Any usage credits he has are untouched by this work, since the monthly credit drains before other sources. On Max 5x the same work would have left $65.

Neither Amara nor Jonas loses interactive capacity. Agent SDK and `claude -p` (non-interactive Claude Code) usage no longer counts toward plan usage limits. Those limits are the same size as before and remain reserved for interactive use of Claude Code, Claude Cowork, and Claude.

**Priya runs the Agent SDK with a Claude Platform API key.** She has no monthly credit, and the June 15, 2026 change altered nothing for her. All $35 is billed pay-as-you-go.